**Worked example: a research query comes back thin**

A lawyer using the privacy-legal plugin from Anthropic's claude-for-legal repository starts the reg-gap-analysis skill, which compares a regulation against current privacy policy and practice:

```
/privacy-legal:reg-gap-analysis "Colorado Privacy Act"
```

Before any drafting, the skill has Claude research the requirements now in force, cite primary sources and confirm currency, because legislative sessions add state laws and regulators' guidance moves the meaning of "compliance" for a control. Anything unconfirmed is to be flagged for an attorney, not stated as a rule.

Suppose the configured legal research tool, which could be Westlaw, a regulator database or a firm platform, returns few results or none. The skill's "No silent supplement" rule applies to such a query whether it concerns a regulation, a guidance document or an enforcement action. Claude is told to report what was found, stop, and not fill the hole from web search or model knowledge without asking. The prescribed message reads:

> "The search returned [N] results from [tool]. Coverage appears thin for [regime / topic]. Options: (1) broaden the search query, (2) try a different research tool, (3) search the web — results will be tagged `[web search — verify]` and should be checked against the issuing authority before relying, or (4) flag as unverified and stop. Which would you like?"

Whether to accept lower-confidence material is the lawyer's decision. If the lawyer picks the third option, the resulting citations remain tagged `[web search — verify]`. Citations retrieved by a tool keep that tool's tag: `[Westlaw]`, `[issuing authority site]` or the MCP tool name. Any citation the lawyer supplies stays `[user provided]`.